**What does a single row from Claude's usage analytics endpoint look like?**

Every row from the Usage and Cost Analytics API (in beta) has three parts. The `starting_at` and `ending_at` fields give the period the row covers. The `group` object holds every dimension, meaning each attribute you can break results down by, such as `model`. The metrics sit in `usage` on `GET /v1/organizations/analytics/usage`, or in `cost` on `GET /v1/organizations/analytics/cost`. This Python SDK example reads from all three parts:

```python
client = anthropic.Anthropic()

rows = client.beta.organization.analytics.usage.list(
    starting_at="2026-09-01T00:00:00Z",
    ending_at="2026-09-08T00:00:00Z",
    time_bucket_width="1d",
    group_by=["model"],
    limit=10,
)

for row in rows:
    print(f"{row.starting_at} {row.group.model}: {row.usage.total_tokens}")
```